The spArxx.io connector is built on MCP, the same open standard that Claude uses for secure, authenticated tool access. Through it, an AI can do four things for a user of the spArxx.io blockchain timestamping service: register timestamps, check the user's balance, retrieve receipts and verify blockchain anchors. All of this happens mid-conversation, with no need to switch apps.